**Uniqueness rule for `secret_name` and `mcp_server_url`**

`secret_name` is the key of an environment-variable credential, and `mcp_server_url` is the key of an MCP credential. In Claude Managed Agents (beta), each value must be unique among the active credentials of one vault, the store that holds secrets for sessions. A duplicate returns a 409. If a vault already has an active credential with `"secret_name": "NOTION_API_KEY"`, a second credential with that same name is refused. The rule counts active credentials only, and archiving a credential frees its key for a replacement.